**SkeletonExample, AllInOneExample, ChatExample and BreakoutExample**

SkeletonExample is a minimal join-meeting example for the Zoom Meeting SDK for Linux, and the Zoom plugin's Linux guide marks it as the place to start. AllInOneExample sits at the other end of the list as the complete demo with all features. Two more examples each focus on one feature: ChatExample shows in-meeting chat functionality, and BreakoutExample shows breakout room management.